**Surely Spellbook runs its own fine-tuned legal model under the hood?**

It doesn't. Spellbook tried fine-tuning early and abandoned it, betting instead on the engineering around foundation models such as Claude. CEO Scott Stevenson said, "Most of the value we add is in the harness that goes around the models," the harness being the software built around the model. Much of that work goes to handling Microsoft Word, whose formatting specification runs over 5,000 pages covering comments, section numbering, and tables. Stevenson explained why it matters: "If you mess up a lawyer's document formatting at all, they just won't use the product."